Marta runs a small catering business and has a venue contract on her laptop. She wants to see the pages while she marks the clauses that worry her, fill in a few blanks, add her signature and end up with a copy she can send back.

The PDF Viewer plugin, in Anthropic's anthropics/knowledge-work-plugins GitHub repository, covers that chain of work. It lets users view, annotate and sign PDFs in a live interactive viewer. With it Marta can mark up the contract, fill forms with visual feedback, stamp approvals and place signatures, and then download the annotated copy. She would begin with `/pdf-viewer:open` to bring the contract into the viewer.

The signature that the plugin places is a visual image only. Its README says that legally binding e-signatures need a dedicated signing service.